The email attribute appears in two places when Claude is connected to Microsoft Entra ID: the single sign-on (SSO) email claim under **Attributes & Claims**, and the SCIM email mapping under the provisioning **Mappings**. The two must be identical, and the typical choice is `user.mail`. Mismatches between them are the most common cause of login failures. The rule matters wherever SCIM provisioning is used, meaning Enterprise plans and eligible Console organizations.